A car-rental firm has a PHP website, a Go back end and some shell scripts, each with its own `while` loop that calls Claude, runs tools and stores history for a damage-report agent. The team wants to stop maintaining three loops.

In Claude Managed Agents (beta), a session replaces the loop. It stores history server-side, and the client sends and receives events. In Python, with an existing `agent` and `environment`:

```python
session = client.beta.sessions.create(
    agent={"type": "agent", "id": agent.id, "version": agent.version},
    environment_id=environment.id,
)
```

The same call elsewhere:

| Client | Call |
| --- | --- |
| PHP | `$client->beta->sessions->create()` |
| Go | `client.Beta.Sessions.New()` |
| C# | `client.Beta.Sessions.Create()` |
| Java, Rust | `client.beta().sessions().create()` |
| CLI | `ant beta:sessions create` |
| curl | `POST /v1/sessions` |

Go uses `New` where the others use a form of `create`. The beta header is `managed-agents-2026-04-01`. After creating the session, each client streams its events and handles any custom tool calls.